**The built-in verbs mod in Claude Code**

The verbs mod is a mod built into Claude Code whose reach widened in version 2.1.333. From that release it also runs in `-p` (as in `claude -p`), in the SDK, in Desktop, and in the IDE extensions. The release changed the effect of disabling it as well: turning the verbs mod off now applies to conversations exported from VS Code.